A game studio's agent maintains a lore document for a fantasy world, and yesterday it overwrote the history of a kingdom. The developer has found the earlier entry in the change list and now needs the complete text as it stood then.

Claude Managed Agents (beta) records each change to a memory, a text document in a persistent memory store, as an immutable memory version with a `memver_...` ID. GetMemoryVersion fetches a single one:

```
GET /v1/memory_stores/{memory_store_id}/memory_versions/{version_id}
```

The response holds the same fields that ListMemoryVersions shows, plus the full `content`. That text is what the studio wants back. It can be written to the lore document through UpdateMemory, `POST /v1/memory_stores/{memory_store_id}/memories/{memory_id}`, which changes `content`, `path` or both by ID.